# Maintainer briefing: where Contract Reasoning's parts live

Contract Reasoning is the contracts skill in Anthropic's Claude for Healthcare plugin, which is experimental and under active development. It answers questions across a set of contracts with cited quotes. This briefing maps common maintenance questions to the files that answer them.

**Run behavior.** Start with `SKILL.md`. It contains the complete flow, covering bootstrap, plan, scope, sweep, triage and the chat answer, with a single pause for confirmation at the plan stage. No separate orchestrating agent executes it. The session that the user talks to runs it, and editing this file is how run behavior is changed.

**Subagents.** The design has only one kind, the reader agents that read contract text. They are launched as plain typed Agent calls.

**Unit of extraction.** The sweep script, `sweep.mjs`, reads the contracts. It can work one document at a time or, with `--groups`, one amendment family at a time. A family is a contract and its chain of amendments. Grouping puts the chain in view of a single extraction, which is where the question of which term supersedes which gets resolved.

**Server code.** The local server's source is under `servers/documents/`. It is written as plain `.mjs` files that run as they are, relies on `node:sqlite` and has no build step. The `.mcp.json` configuration runs `src/index.mjs` directly.

**Database definition.** `schema.sql`, also in `servers/documents/`, declares the tables, the views and the triggers. When a citation is inserted, it is verified against `documents.content`.